**Organization** is the entry to select in the dropdown menu at the top of the Claude Console's Data retention page when the **Encryption keys** section isn't there. That section is where Claude Platform administrators add and verify customer-managed encryption keys (CMEK), such as a key created in AWS KMS. Its address is https://platform.claude.com/data-controls/retention#encryption-keys.